**I'm new to multiagent sessions in Claude Managed Agents. A subagent is waiting on me, and I'm not sure how to get my reply to that particular thread. How do I address it?**

You don't need to work out the routing. Post your response to the session, and the server delivers it to the correct session thread automatically. Which event you post depends on what the subagent needs:

* For a permission request, send `user.tool_confirmation` with `tool_use_id`.
* For a custom tool result, send `user.custom_tool_result` with `custom_tool_use_id`.

In the Python SDK, both go through `client.beta.sessions.events.send`. Managed Agents is in beta. Other SDKs spell these fields differently: Java uses `toolUseId` and `customToolUseId`, PHP uses `toolUseID` and `customToolUseID`, and C# and Go use `ToolUseID` and `CustomToolUseID`.